Keeping test, internal and employee orders out of query results takes three conditions in the sample ShopCo skill from Anthropic's `data` plugin: `order_status != 'TEST'`, `customer_type != 'INTERNAL'` and `is_employee_order = FALSE`. Revenue metrics add a fourth, `order_status NOT IN ('CANCELLED', 'FRAUDULENT')`, which removes cancelled and fraudulent orders. The skill says these `WHERE` conditions apply every time, with an exception only when explicitly told otherwise. They are supplied as ready-to-paste SQL under the heading Standard Filters in the example skill generated by `data-context-extractor` for the fictional company.